**Bolding in the S&P Global equity research tear sheet**

The formatting notes of the S&P Global equity research tear sheet include a rule for bold type: "Bold any metric showing a notable inflection." An inflection here means a change in direction or trend, and the tear-sheet skill names growth turning positive, margin expansion and margin compression as examples.